**How to run a first screen on an inbound private-equity deal with `screen-deal`**

This guide covers the `screen-deal` slash command from the private-equity vertical plugin in anthropics/financial-services, Anthropic's GitHub repository for financial-services workflows. The command is meant for inbound deals presented as a teaser (a short introductory deal document) or a CIM (confidential information memorandum).

1. **Check what you have.** You may hold the CIM or teaser as a file, or you may only be able to describe the deal. The command handles both cases because its one argument is optional.

2. **With a file, pass its path.** The argument hint reads "[path to CIM/teaser file]". The command's instruction to Claude for this case is "If a file path is provided, use it."

3. **Without a file, run the command with no argument.** Claude is then instructed to ask you for the deal materials or a description, so be ready to supply one or the other.

4. **Know what the screen measures.** The command directs Claude to load a skill called `deal-screening` and to "quickly evaluate an inbound deal against the fund's investment criteria." The yardstick is the fund's own criteria, and the evaluation is meant to be quick.

5. **Send the result for review.** According to the repository's README, its agents do not make investment recommendations, every output is staged for human sign-off, and you are responsible for verifying outputs.

To read the command's definition, open `plugins/vertical-plugins/private-equity/commands/screen-deal.md` in the repository. It is a short Markdown file that holds the description "Screen an inbound deal (CIM or teaser)", the argument hint, and the instructions that Claude follows.